# Five mistaken beliefs about thinking blocks in the Claude API

Thinking blocks are the entries in a Messages API response's `content` that hold Claude's reasoning or a progress update. These beliefs about them lead to wrong code.

**"A block with no text is corrupt."** The `thinking` field may be an empty string whatever `display` is set to. Provided that it has a signature, the block is valid.

**"Filling in an empty block gives Claude notes to read."** The API ignores text added to an empty thinking block.

**"The summary is what Claude remembers, and what I pay for."** With `display: "summarized"`, the visible text is a digest of the key ideas, written by another model and never given to the thinking model. Output tokens cover the full thinking, however short the digest is.

**"Stripping old thinking is the way to control cost."** On a later user turn, sending the blocks back is the recommended practice. The API decides by model which blocks to keep, and it bills only for those. Omitting earlier turns' thinking is permitted outside a tool loop, except for a block that lies between two that stay. The same advice covers blocks that another model wrote: send them. Any that the current model can't read are dropped free of charge, whereas removing them in client code also forfeits a fallback credit.

**"A truncated block must be deleted."** When `max_tokens` cuts a thinking block short, the API accepts that block as long as a `user` message comes after it. A request whose last element is a thinking block returns a 400 error.